**Q: Why does `claude --bare --bg` exit with an error in my script?**

Check whether the API key is approved and whether the background service has it. Claude Code 2.1.326 (November 16, 2026) changed how `--bare` sessions behave on an unapproved API key, in two ways. First, moving such a session to the background became refused in most setups. Second, this command began exiting with an error if the background service lacks the key:

```
claude --bare --bg
```

Both changes concern `--bare` sessions on an unapproved API key. The wording for the first was "most setups", so the refusal to move a session to the background is not universal.